**A file refused in a skip-all-approvals Cowork session**

Skipping all approvals in a local Cowork session did not give unrestricted file access for artifacts after September 10, 2026. Two kinds of local file were refused from Claude Code 2.1.268 onward: one reached through a symlink, and one located outside the folders belonging to the session. Previously these were read with no prompt. The refusal came from the Artifact tool.